A team lead overhears a colleague say that nobody should ever change settings once Claude Code is running. She likes a large model for hard design problems and a smaller one for routine edits, so she wants to know whether the rule is real.

Lydia Hallie's article "Maximizing the value of your Claude Code sessions" says it is not: "None of this means you should never switch models or effort." What matters is timing. Each model has its own prompt cache, the stored state that makes resending an unchanged conversation cheap, and the effort level is part of what that cache is keyed on. A switch makes the conversation get processed again at full price.

The cheap moments for `/model` or `/effort` are the start of a session and right after a `/clear`. The expensive moment is the middle of a long conversation.